**Q: Honestly, an agent that does one small job feels like a waste of effort. Shouldn't our bank's first agent handle a whole workflow?**

Anthropic advises the opposite. Its article "Building AI agents for financial services" (October 30, 2025) says to start with agents that handle one straightforward task, such as flagging unusual transaction patterns, monitoring compliance deadlines, or automating document classification.

Part of the payoff is learning. According to the article, each low-risk deployment helps teams develop a practical understanding of agent capabilities, limitation patterns, and integration requirements. Technical staff learn to fine-tune prompts and monitoring systems where mistakes are learning opportunities rather than costly errors. When the organization later takes on higher-risk use cases, it has capabilities and confidence built through experience instead of theoretical assumptions.